`SetExtraFields` gives Go developers a second way to add an undocumented field to the JSON body of a Claude API request. In the Anthropic Go SDK you call it on the params struct, the typed value that describes the request, such as `anthropic.MessageNewParams`. It serves as an alternative to the request option `option.WithJSONSet()`. Both concern the body; an undocumented query string parameter is sent with `option.WithQuery()` instead.